Halfway down the restore instructions, a developer at a pet-grooming booking app gets stuck. The steps keep mentioning an "old" release and a "new" release, but his team runs one version and only wants last night's data back after a cleanup job went wrong.

Self-hosted Claude Managed Agents supports restoring a database backup without changing releases. In that case, "old" and "new" in the steps both mean the release that the team runs. Where a step asks for the old release's archive and settings, he prepares those of the current release. Where it says to download Files API outputs while the new release is still running, he does that on the same deployment before stopping it.

Staying on one release doesn't reduce the loss: whatever clients have written since the backup started is still discarded.